While reviewing a colleague's shell script that looks up an encryption key record, Hana notices that the request carries no version line. She wonders whether that is a mistake and, if she adds one, which value to write.

The script calls the Claude API's Get External Key endpoint, `GET /v1/organizations/external_keys/{external_key_id}`, a beta organization endpoint that returns one external key config (a CMEK key record) from the caller's organization. For this endpoint, `anthropic-version` is an optional string header, so it is not a required part of the request. The reference examples for the direct Claude API, Claude Platform on AWS and Google Cloud (Anthropic managed) all send it with the value `2026-10-21`. Hana adds it to match them:

```bash
curl https://api.anthropic.com/v1/organizations/external_keys/$EXTERNAL_KEY_ID \
    -H 'anthropic-version: 2026-10-21' \
    -H "Authorization: Bearer $ANTHROPIC_API_KEY"
```